Before a two o'clock briefing, a public health coordinator named Amara has to get through a long PDF report. Her habit has been to copy paragraphs out of the document and paste them into Claude a few at a time.

Attaching the file replaces that work. In Claude Desktop connected to Claude for Government, Claude reads files the user attaches, such as PDFs and text files. Amara adds the report with the plus button and asks for a summary. The same steps work for the text file of field notes she receives afterward. If her app is a version before version 4 and shows Chat and Cowork, she chooses Chat first, since Chat is the choice for attached files.